**`ProjectsOutput`, the result of the `Projects` tool**

`ProjectsOutput` is the output type of the `Projects` tool in the TypeScript Agent SDK. It is a discriminated union, meaning one field decides which shape the object has. That field is `method`, which mirrors the input and takes five values: `project_info`, `project_read`, `project_search`, `project_write` and `project_delete`. Each of the five variants can include an optional `notice` string.

```typescript
// common members of each ProjectsOutput variant
{ method: "project_info"; notice?: string }
{ method: "project_read"; notice?: string }
{ method: "project_search"; notice?: string }
{ method: "project_write"; notice?: string }
{ method: "project_delete"; notice?: string }
```